**I'm on version 1.0.0 of the Anthropic.Bedrock package for C#. Does it cover Claude Managed Agents running on Amazon Bedrock, or do I need to upgrade?**

You need to upgrade. Support for Claude Managed Agents on Amazon Bedrock arrived in version 1.1.0 of the Anthropic C# SDK's Anthropic.Bedrock package, released on 2026-12-01, whereas 1.0.0 came out earlier, on 2026-10-21. One detail can confuse people: version 0.3.0 (2026-04-08) had already added API support for Claude Managed Agents, but that release made no mention of Amazon Bedrock. The release that named Amazon Bedrock as the platform was 1.1.0, so use that version or a later one.